**Claude for Small Business: a timeline from the spring tour to the fall**

Anthropic's changelog entry on the Claude for Small Business plugin, the entry that announced 27 new integrations, refers to three points in time.

**Spring: the tour.** Small business owners made requests during a spring tour. According to Anthropic, the workflows in Claude for Small Business were built around what those owners asked for.

**The update: 43 workflows.** As of the announcement, Claude for Small Business includes 43 workflows. In Anthropic's account, they extend Claude's role from running the back office to growing the business. The plugin that holds these workflows runs in Claude Cowork. An owner begins by installing the plugin there and running this command:

```
/smb-onboard
```

After the command, the owner connects the tools the business uses and picks a task. Installation comes first, the command second, the tool connections third and the choice of task last.

**Through the fall: workshops and webinars.** The announcement stated that free workshops in 10 US cities would run through the fall, and that partner webinars would run over the same stretch.

The two seasons play different parts in the announcement. Spring is when owners on the tour said what they wanted, which Anthropic credits with shaping the workflows. Fall is the season through which the workshops and webinars were to run.